A grant-finding agent for nonprofits runs on Claude Managed Agents. Its developer wrote a watchdog script that estimates cost every minute and kills any session that looks too expensive, which also throws away half-finished searches.

Session budgets, added on August 7, 2026, replace the watchdog. A budget is a hard cap on one session's spend, priced at public list rates. Its amount is given in cents: "500" is $5, and a $20 cap is "2000".

A session that reaches its budget does not start new model requests. It pauses with the stop reason `budget_reached`. The developer's code can watch for that value, check whether the search is worth continuing, and then change or remove the budget, either of which resumes the session.